App Attest is the Claude API authentication method for iOS and macOS apps. With it, an app calls Claude straight from the device, and you register the app to use it. The app receives a short-lived access token for one workspace in your organization, which reaches Messages and token counting. No API key has to be created, copied, or rotated.